**Why Cyera Moved Beyond the Terminal**

Cyera is a large North American cybersecurity company. Its AI Security platform discovers and classifies data everywhere it lives and knows which AI agents and identities can reach it. Anthropic's Claude Enterprise case study on Cyera, which lists AWS as the partner, describes Claude as the default way the company's roughly 1,500 employees work. R&D uses Claude Code, and everyone else uses Claude Cowork.

That division grew out of an earlier access problem. Claude Code had spread across most of R&D, and the engineers driving its adoption began teaching go-to-market leaders to install it. A few took to it, but most stalled at the command line. Joe Tustin, Cyera's Principal Technologist for Applied AI, recalled that non-technical colleagues learned to navigate their file directories, "but they were uncomfortable to run commands and connect to Snowflake through an API."

Leaving those employees without a tool carried its own risk. "Saying no AI is not a strategy," Tustin said, because people end up using AI on their own, completely outside their company's network. His advice to companies worried about this unsupervised use, known as shadow AI, was to give employees a sandbox environment to test in.

Cyera weighed building its own wrapper around Claude Code, an app it would maintain and push to laptops, and it surveyed open-source agentic AI projects. Every option required an engineer at the keyboard. The company settled on Claude Cowork, which put agentic capability into an approachable interface. VP of AI Steve Klementowski explained the goal: "We knew we wanted a general-purpose agentic tool so that people could solve their own workflows."